**Q: I run a strict OAuth server that rejects unknown parameters. While wiring up an MCP connector for Claude for M365, I see a `resource` parameter in the requests. What is it, and can I refuse it?**

Your authorization server has to accept it. The parameter follows RFC 8707. Whenever the Claude Office add-in on a third-party platform uses your MCP server's protected-resource metadata (the RFC 9728 document that names the authorization server), it takes the `resource` value from that metadata and sends it as the `resource` parameter. It does this on both its authorization requests and its token requests.